When people query Sisense through Claude and see only text, with no charts or dashboards, a possible cause is a missing entry in Sisense's CORS allowed origins. Visuals do not render until an admin has added `https://*.claudemcpcontent.com` to those origins. The marketplace listing for the Sisense MCP connector tells admins to make this change first, ahead of anything else.